Priya manages a small furniture showroom. She noticed that an AI tool wrote a fluent reply to an angry customer about a scratched table, and now she is tempted to let it answer the whole inbox.

The 4D Framework, as taught in Claude Academy's AI Fluency for Small Businesses course, handles this choice under Task Delegation. Task Delegation means asking "should AI do this?" and not just "can it?" A fluent draft answers only the second question. The course names documented FAQs as great candidates for AI, while complaints and judgment calls stay with humans. Priya can therefore split her inbox: questions already answered in the showroom's written FAQ go to the automation, and the scratched-table complaint goes to her or a staff member.